A weather-alert service has a lead agent that calls on a reviewer, a test writer and occasionally a copy of itself. For huge refactors the developer wants bulk, file-by-file processing, but only the reviewer should take part in it. He wonders whether he needs a second lead with a shorter list of helpers.

One lead is enough. In Claude Managed Agents (beta), the `multiagent_20261001` config has two blocks: `subagents`, for agents the lead spawns into their own threads, and `workflows`, for workflow runs, which handle work with many pieces. Each block carries its own `predefined_agents` list and its own `inline_agents` setting, so the two lists can differ. In the Python SDK, the lead's `client.beta.agents.create` call takes:

```python
multiagent={
    "type": "multiagent_20261001",
    "subagents": {"type": "enabled",
                  "predefined_agents": [reviewer.id, test_writer.id, {"type": "self"}],
                  "inline_agents": {"type": "disabled"}},
    "workflows": {"type": "enabled",
                  "predefined_agents": [reviewer.id],
                  "inline_agents": {"type": "disabled"}},
}
```

The lead's `system` prompt should also say which tasks start a workflow run.